**Our production service signs requests with AWS SigV4 and makes plain, non-batch calls to one workspace on Claude Platform on AWS. What does a least-privilege policy look like?**

One `Allow` statement with five actions does it, with the workspace ARN as the `Resource`:

```json
{
  "Version": "2012-10-17",
  "Statement": [
    {
      "Effect": "Allow",
      "Action": [
        "aws-external-anthropic:CreateInference",
        "aws-external-anthropic:CountTokens",
        "aws-external-anthropic:GetModel",
        "aws-external-anthropic:ListModels",
        "aws-external-anthropic:GetWorkspace"
      ],
      "Resource": "arn:aws:aws-external-anthropic:us-west-2:123456789012:workspace/wrkspc_01AbCdEf23GhIj"
    }
  ]
}
```

Substitute your own region, account ID, and workspace ID in the ARN; the region is the one the workspace is bound to. The policy presumes SigV4. Should the service move to an API key, add a separate statement allowing `aws-external-anthropic:CallWithBearerToken` on `Resource: "*"`.